Visual access to a browser that Claude is controlling inside Docker comes from a VNC/NoVNC server, which sits beneath an XVFB virtual display in the container's stack. Above the display, Playwright and Chromium carry out the automation, the Claude API with the browser tool directs them, and the user works in a Streamlit interface. These five layers in one container make up the architecture of Anthropic's Browser Automation Demo, `browser-use-demo` in the claude-quickstarts repository.